A team starting fresh on code that pulls Claude API costs for its organization has two endpoints in view, and only one is meant for new work. The older one, `GET /v1/organizations/cost_report`, is legacy and sits in the legacy Usage and Cost API. The right choice for a new build is in the Usage and Cost Analytics API: `GET /v1/organizations/analytics/cost`. A team whose code already calls the older endpoint has a migration path away from the Usage and Cost API.